The `model-update` command, found in the equity-research plugin of Anthropic's anthropics/financial-services repository on GitHub, hands its work to a skill of the same name. It instructs Claude to load the `model-update` skill and then put fresh inputs into a financial model. Three kinds of input are named: new earnings, guidance, and revised assumptions. The instruction in the command file reads:

```
Load the `model-update` skill and plug in new earnings, guidance, or revised assumptions.
```

The repository's README says its agents draft analyst work product, including models, for review by a qualified professional.